Missing GitHub data in Claude Code contribution metrics (public beta, Team and Enterprise plans) takes two forms. In one, the app is authenticated but nothing appears, and the things to verify are that the Claude GitHub App is installed and that team members have begun using Claude Code. In the other, the Claude GitHub App is not yet installed on the organization's GitHub account, and the message shown is "GitHub app required. Install the GitHub app to view analytics."